**Q: I imported my old sessions into Claude Desktop a while ago, and now one wants me to click "Trust and resume". Is something wrong with it?**

That prompt is expected. Claude Desktop v1.30096.1 (2026-08-13) changed `claudeAiImport`, the history import feature in third-party (3P) deployments, so that an imported session asked the user to confirm once before Claude continued it for the first time. "Trust and resume" is that confirmation. The change also applied to sessions imported before the update, which explains why an older import shows it. Confirm when you want Claude to carry on with that session; the app asks once for it.